**Q: My guess is that most of our analysts would begin with the plain chat app before touching anything fancier. Is that how it tends to go?**

A: Your guess matches what Anthropic says. Its guide "Claude for the financial industry" describes Claude Chat as often the first place a new user starts. Claude Chat is the Claude web and desktop app at Claude.ai, a chat interface for conversational drafting, research and analysis, and it runs in the browser, on desktop and on mobile. The guide gives two examples for an analyst: summarizing an earnings transcript, and pressure-testing a thesis before a memo goes to the committee.